**Q: The Claude API's approve response for increase requests has both `spend_limit` and `spend_summary`. They sound like the same thing to me. What's the difference?**

One is a configured limit and the other is a row from a report. In the `IncreaseRequestApproveResponse` object, the two fields are declared with different types:

```
spend_limit: SpendLimit or null
spend_summary: SpendSummary or null
```

A `SpendLimit` is a configured spend limit, meaning a cap on metered spend for one scope and period. A `SpendSummary` is the per-member effective-limit report row associated with `GET /spend_limits/effective`. For the configured cap, read `spend_limit`; for the member's row from the effective-limit report, read `spend_summary`. Either field can be `null`, so code should check before reading from them.